**Paused or finished? Two fields decide**

After sending a tool result, a client has to work out whether code in the container needs another one. A paused Claude API response shows two signs together: it stopped with the value `"tool_use"`, and it contains a `tool_use` block attributed to a code execution version such as `code_execution_20260120`. The first sign is in `stop_reason`, and the second is in each block's `caller`. Checking every block matters, because a client should be ready for direct calls too. This check belongs to programmatic tool calling, which requires code execution tool version `code_execution_20260120` or later.